Enterprise Frontier Safeguards (EFS ZDR, in beta) is a Claude API data handling arrangement that is neither HIPAA-eligible nor covered under a Business Associate Agreement (BAA). When a company confirms, in order to get EFS, that an organization doesn't process protected health information (PHI), Anthropic records the confirmation. From then on the organization can't enable HIPAA readiness, and the Claude Console hides its **HIPAA compliance** card. Run PHI workloads in a separate organization, and never send PHI to a workspace that uses EFS.